**Did hardening the auto mode classifier generalize?**

About half of the formerly missed attacks were caught, while roughly 2% of the formerly caught attacks slipped through: that was the trade measured after Anthropic strengthened the tool-call classifier in Claude Code's auto mode. The measurement addresses whether the fixes work on new attacks or only on the examples Anthropic had been shown. Anthropic reads it as suggesting the former, since the attacks were kept from it and tuning to them was impossible. The held-out set was run by Apollo Research, the UK-based AI safety startup.